**Q: I assumed the Carta Cap Table plugin for Claude only handles the ownership table itself. Is that right, or does it go further?**

It goes further than the cap table. Carta Cap Table is a plugin listed in the Claude plugin marketplace at claude.com/marketplace/plugins/carta-cap-table, and its listing describes it as "skills and hooks for querying cap tables, grants, SAFEs, 409A valuations, financing rounds, and more." A second description on the same page names waterfall scenarios among the things it can query.

Taken together, the listing names six subjects: cap tables, grants, SAFEs, 409A valuations, financing rounds and waterfall scenarios. Both descriptions end with "and more," so the six named items are not presented as a complete list. The components that the listing says the plugin provides are skills and hooks, and the activity it names is querying.